A knitting-pattern converter sends Claude the same long table of stitch abbreviations with every request, and most of it comes from the prompt cache. In code review, a colleague flags the token report: "You forgot the cached part. Add it to the input."

The original report was right. On the OpenTelemetry spans from the Claude API and the Anthropic SDK, `gen_ai.usage.input_tokens` already includes the tokens read from the prompt cache and the tokens written to it. Adding the cache usage attributes on top would count those tokens a second time.

The report should keep summing only `gen_ai.usage.input_tokens` and `gen_ai.usage.output_tokens`. On the API side, it takes them from `anthropic.model_request`, `anthropic.compaction` and `anthropic.session.outcome_evaluation` spans, since a request's tokens can also be on its other spans.